**Request higher limits** is the Claude Console button that Claude Platform on AWS organizations use to ask for higher rate limits or a higher usage tier. Sign in with the Admin role, open `platform.claude.com/spending/rate-limits`, and click the button. Complete all of the form's fields, then click **Send request**. Anthropic support reviews what you sent and answers at the contact email address from the form. Each organization may submit a single request per 24 hours.